**Prompt review: requesting a Claude Design prototype from Claude Code**

An engineer working in a large repository, with no design system set up, drafted this request for Claude Design, the feature that builds clickable prototypes:

> "Make a search page."

**Where it is asked.** The engineer was right to send it from a Claude Code session inside the project. A design can also start in any conversation on the web or in the desktop app, or from Artifacts in the sidebar by choosing Design under "Make something new". In Claude Code, though, Claude can read the repository and pick up the product's existing colors, type and spacing, with nothing to set up first.

**Missing behavior.** A feature prompt should describe the screen, its sections and how they behave. The draft gives none of that. For a multi-screen flow, the prompt would walk through the journey one step at a time.

**Missing component guidance.** Naming components tells Claude which ones to use, and a large repository calls for pointing at the package or folder that contains them.

**Missing review plan.** The team is undecided about the layout. Asking for each approach on a separate artboard (the space holding one screen) lets reviewers compare them side by side.

**Revised prompt:**

> "Prototype a search experience with filters, faceted results, and a detail panel that slides in from the right when you click a result. Make it clickable. Use the ProductCard component. Show one layout with a left sidebar and one with top tab navigation, each on its own artboard."

The engineer also added a line naming the folder where the components live.